An account executive asks Claude in Slack to turn quarterly results into a web page for a meeting. It worked last month in the internal sales channel, but in the channel where a client sits as a Slack guest, Claude doesn't publish anything.

What he wants is an artifact, a web page hosted on claude.ai. In Claude Tag, when **How should Claude work in channels with guests** is set to **Channel only**, Claude keeps replying in a channel with guests but doesn't publish artifacts while a guest is present. That value takes effect where the **New** Claude Tag version answers.

To get the page published, he makes the same request from a channel without guests, such as the internal sales channel.